**Contents of a message thread, item by item**

Message threads (beta header `message-threads-2026-08-12`) store three things for the Claude Messages API. One is the conversation that the API sends to the model. Another is the `system` and `tools` values supplied in the create request, the first request of the thread. The last is a fingerprint of the fixed fields, against which later requests are checked. Files are not copied in. The thread refers to them, so each file in the conversation has to remain available for as long as the thread is used.